Batch Processing and the `/claude-api cost-optimize` subcommand are the two destinations that the `/claude-api latency-optimize` workflow names for Claude API traffic that nobody waits on. Latency optimization aims to cut the time per completed task so that a wait gets shorter. When the workload has no one waiting, the workflow says so plainly and points the developer to cost optimization and Batch Processing instead of looking for speed gains.